**An ID in a request decision that matches no connector `id`**

Comparing the identifier on a connector request decision with the `id` values from `GET /v1/organizations/connectors` (Connectors API, beta for Claude Enterprise) mixes two kinds of ID. The Compliance API's Activity Feed names the directory connector that the request concerned, not the organization's connector record. Decisions taken in claude.ai add a further caution, as they may carry an older identifier. The field in question is `mcp_server_id` on `admin_connector_request_resolved`.